**Once the MCP Enterprise IG has gathered requirements, who actually hears about them?**

Other groups in the Model Context Protocol (MCP) community receive them as recommendations. The Enterprise Interest Group (Enterprise IG) provides structured input from enterprise practitioners on enterprise-specific requirements to the Authorization IG, the Security IG, the Gateways IG, and other groups, where IG stands for Interest Group. Enterprise auth requirements, for instance, go to the Authorization IG as input to its specification work. The Enterprise IG itself stops at problem statements, use cases and recommendations, and it leaves concrete specification changes to the appropriate Working Groups.